**Checking that a whole-application EFS setup works**

*How can I tell our Enterprise Frontier Safeguards setup is working before launch? We use one user profile for the whole app on Claude Platform. Should I test now, while approval is pending?*

Run the verification after the user profile is approved and before any real traffic. Send test requests, then look in your bucket and check that new objects appear there. As with every request on the whole-application path of Enterprise Frontier Safeguards (EFS), the tests should include the profile's ID in the `anthropic-user-profile-id` header and go through the workspace with EFS on. If you're still waiting on approval, your Anthropic account team is the contact for following up.